**Effort on Claude 4.6 and later**

Effort is the setting that governs thinking depth, meaning how deeply Claude reasons, on Claude 4.6 and later models. It works alongside adaptive thinking, the thinking configuration those models should run with. An integration that still uses extended thinking has two changes to make in the Claude API: switch over to adaptive thinking, then rely on effort for depth. The older `budget_tokens` setting cannot fill that role from Claude 4.7 onward, since those models return a 400 error for it.